**How to keep credentials away from scripts in Claude Managed Agents**

In Claude Managed Agents (beta, header `managed-agents-2026-04-01`), async tools let the agent invoke tools from scripts. Whatever credential a script's calls are able to use, the script can act with. That matters for approvals, because certain credentials let a script answer the question that was meant for a person.

1. **List the credentials that tool calls can use.** Include anything handed to the agent and, for a self-hosted worker, anything on the worker that a call could reach.

2. **Withhold Developer API keys and Claude API access tokens from the agent.** If a script's calls can use either one, that script is able to confirm its own call.

3. **Separate tool calls from a worker's cloud credentials.** A self-hosted worker may hold AWS or Google Cloud credentials. A script whose calls can use them can likewise confirm its own call. Execute tool calls in a place from which neither those credentials nor the cloud metadata server is reachable.

4. **Check who can send custom tool results.** A custom tool's result arrives as `user.custom_tool_result`. In every environment, a script can send that result itself once it has a call that can use a credential the API accepts for it. In a self-hosted sandbox, the same is true of any code that can use the worker's credential.

5. **Stop relying on results as approval.** Because of step 4, a custom tool result that reports a person's consent does not prove that the person consented, and a risky step should not run on the strength of it.